A user who holds an .mcpb file, the package format for Claude Desktop's desktop extensions (local Model Context Protocol servers), installs it from the advanced part of the settings instead of from the directory. The path starts at Settings > Extensions and continues through "Advanced settings" to the section named Extension Developer. There the user clicks "Install Extension…", chooses the file and follows the prompts that appear.